`GetFile` and `GetSkill` are IAM actions on Claude Platform on AWS that authorize content downloads in addition to metadata reads. The download routes they include are:

```text
GetFile   GET /v1/files/{id}/content
GetSkill  GET /v1/skills/{id}/versions/{version}/content
```

`GetFile` also returns file metadata, and `GetSkill` also covers skill and version metadata. Read-only access on the platform consequently lets a principal retrieve the bytes, beyond listing what exists.